**Two-stage testing of candidate latency changes**

Two-stage testing is the way to evaluate a set of candidate latency changes to a Claude API workload. In the first stage, every candidate runs by itself against the current setup, meaning the configuration the application uses today. In the second stage, only the candidates that helped are applied together and measured as a group. The second stage exists because latency effects don't simply add, so the separate results can't predict what the combination will do.